**Reading the punctuation in a Claude Haiku 4.5 model string**

A model ID is the string that tells a platform which model to run. Claude Haiku 4.5 is offered in seven places, and the shape of the string often reveals which one a configuration was written for.

*A bare name with no date.* `claude-haiku-4-5` has two roles. On the Claude API it is a convenience alias, a short name that resolves to the pinned snapshot `claude-haiku-4-5-20251001`. On Microsoft Foundry and on Claude Platform on AWS it is the model ID itself.

*A date after a hyphen.* `claude-haiku-4-5-20251001` is the Claude API's pinned ID. Claude Models on Google Cloud (Anthropic managed) accepts this identical string, so seeing it does not settle which of the two is in use.

*A date after an @ sign.* `claude-haiku-4-5@20251001` belongs to Claude Models on Google Cloud (Google managed). One character separates it from the Anthropic managed form.

*An `anthropic.` prefix.* `anthropic.claude-haiku-4-5` is the Amazon Bedrock ID. It carries no date.

*A `global.` prefix and a version suffix.* `global.anthropic.claude-haiku-4-5-20251001-v1:0` is the ID for Amazon Bedrock (bedrock-runtime).

Five distinct strings therefore cover all seven platforms: the Claude API, two Amazon Bedrock offerings, two Google Cloud offerings, Microsoft Foundry and Claude Platform on AWS. Three of the strings (the @ form and the two Bedrock forms) point to exactly one platform. The other two are shared, so a reader needs more context to tell where the request is going.